`mongodb-mcp-setup` is a skill in MongoDB (Self-Managed MCP), a Claude marketplace plugin that reaches MongoDB deployments through a self-managed MongoDB MCP server. The skill guides users through configuring that server's key options. One case it is meant for is a user who has installed the MongoDB MCP server but hasn't configured the required environment variables.